**`block.type` selects which attributes to read**

`block.type` labels each content block in a Claude response, and code that inspects a response with thinking and tools branches on it. With the Anthropic Python SDK, a `thinking` block exposes reasoning in `block.thinking`, a `text` block exposes prose in `block.text`, and a `tool_use` block exposes the requested tool in `block.name` and its arguments in `block.input`. On Claude Sonnet 5.5, `block.thinking` is empty unless the request sets `"display": "summarized"` in `thinking`.

```python
for block in response.content:
    if block.type == "thinking":
        print(block.thinking)
    elif block.type == "text":
        print(block.text)
    elif block.type == "tool_use":
        print(block.name, block.input)
```